**Need the exact model IDs that work with server-side fallback. Is `claude-mythos-5-1` one of them?**

Yes, it is. Ten models support server-side fallback, the Claude Messages API beta (`server-side-fallback-2026-07-01`) that retries a refused request on another model:

| Family | Supported model IDs |
|---|---|
| Fable | `claude-fable-5-2`, `claude-fable-5-1`, `claude-fable-5` |
| Mythos | `claude-mythos-5-2`, `claude-mythos-5-1` |
| Opus | `claude-opus-5-6`, `claude-opus-5-5`, `claude-opus-5` |
| Sonnet | `claude-sonnet-5-6`, `claude-sonnet-5-5` |

For a model that isn't in the table, use client-side fallback, in which the SDK retries. Choosing backup models is a separate check: any model you name in `fallbacks` must be one of the requested model's permitted fallback models.